On the Kubernetes cluster of a weather balloon research lab, agents need launch-log tools from a host whose certificate was issued by the lab's own authority. The server values file has no trusted authority configured yet.

Self-hosted Claude Managed Agents on Kubernetes takes a private certificate authority through a ConfigMap. The engineer saves the authority's certificate as `ca.pem`, sets `server.trustedCA.configMapName` to `cma-trusted-ca` in the server values file, and creates the ConfigMap:

```bash
kubectl -n cma-server create configmap cma-trusted-ca --from-file=ca.pem
```

This command is for the case where `server.trustedCA.configMapName` isn't set. Had it already named a ConfigMap, the certificate would go into that ConfigMap's `ca.pem` instead.

With the certificate given to the server, the engineer allows the host of the Model Context Protocol (MCP) server, the service providing the launch-log tools, and applies that change.